# Decision guide: authorization server, gateway, or JWT bearer credential in Claude Tag

Three Claude Tag options involve signed tokens and are easy to confuse. The right one depends on who checks what.

**Do you run an OAuth 2.0 server that issues tokens for your APIs?** Choose the connection that the console labels **Authorization server**. Claude hands your server a short-lived identity token, gets one of your access tokens back, and uses that access token for its API calls.

**Will your own service verify Claude's identity token on every request?** Connect a gateway instead.

**Did a vendor give you a private key for signing assertions to its API?** Salesforce is an example of such a vendor. That case calls for the OAuth 2.0 JWT bearer credential type, and an authorization server connection is the wrong fit.

Two practical differences follow once you have narrowed the choice to a gateway or an authorization server.

The first concerns testing. When a gateway is connected, the console runs a probe called the *connection check*. That probe doesn't run for token endpoints, so connecting an authorization server gives you no such test. Keep it separate in your mind from the *subject check*, which is work your own server performs on every identity token to confirm that the token belongs to your organization.

The second concerns capacity. An organization can register up to 5 gateways for federated agent access, and an authorization server draws on the same allowance. Its audience address counts as one of the five. That address is the value in its **Issuer URL** field, or its token endpoint when the field is empty. An organization with four gateways registered therefore reaches the limit when it adds one authorization server.